# Shopify, Square, NetSuite and CSV compared

The inventory-planner skill, part of the `small-business` plugin in Anthropic's GitHub repository anthropics/knowledge-work-plugins, can take sales and stock data by four routes. Its reference file `data_sources.md` covers each one, along with what the data must contain before the math can be trusted.

| Route | Standing | What it supplies |
|---|---|---|
| Shopify | Preferred source | Orders with line items, inventory levels per variant per location, and product and variant records for cost, price and vendor |
| Square | Same shape as Shopify, different names | Sales from transactions, stock from the item catalog inventory counts |
| NetSuite | The ERP path for the top end | Item records with cost, preferred vendor, lead time and reorder points already set by someone |
| CSV | Fully supported first-class mode | A sales history file and a stock file, as two files or one |

Each route has its own condition. Shopify orders are pulled over at least 90 days, or 400 days when seasonality is in scope. Square inventory tracking is often partially enabled, so the skill checks which items actually have counts before it treats a zero as a zero. NetSuite's stored reorder points are frequently years stale, which is why the skill uses them "as context, not as truth" and considers it useful to show where the computed number diverges from the stored one. For CSV files, the skill accepts whatever column names the owner's system exported, maps them, and reports the mapping back so that a wrong guess is caught before it becomes a purchase order.

Whichever route is used, a missing required field is asked for once and remembered.